A server that listens on a port other than 443, speaks only unencrypted HTTP, or has a hostname that resolves only inside a private network does not qualify to receive Claude Managed Agents webhooks. HTTPS on port 443 at a hostname that resolves publicly is what Anthropic requires of the endpoint URL entered at registration in the Console.